**Worked example: four tasks on one Power BI report**

Suppose that an analyst maintains a Power BI report showing cost and revenue, and has added the Claude marketplace plugin Power BI Skills - Automations.app. Four tasks come up. Each one lines up with a skill as the plugin's listing describes it.

1. **The revenue total differs from an exported file.** This is a case for `power-bi-metric-reconciliation`. The listing says that the skill reconciles cost, conversion, revenue, and ROI reports in Power BI, and it names two things to reconcile them with: source exports and a metric contract.

2. **The analyst wants a join looked over.** Joins fall under `power-bi-power-query`, a review skill. Besides joins, its listed topics are Power Query M transformations, data types, query folding, and data quality for Power BI.

3. **Colleagues say that the report is slow.** Here the relevant skill is `power-bi-performance-diagnostics`. It works with Performance Analyzer to diagnose report slowness, and it distinguishes a bottleneck in a visual from one in DAX, in the model, or in the source.

4. **The analyst decides to adopt incremental refresh.** The planning belongs to `power-bi-incremental-refresh`, which the listing ties to incremental refresh policies, to RangeStart and RangeEnd filters, and to partition validation for Power BI.

The four tasks follow the verbs that open the four skill descriptions, in this order: reconcile, review, diagnose, and plan.